**Getting Claude Code to launch after a managed policy parse failure**

Your personal settings files are neither the cause of nor the cure for a Claude Code exit over an unparseable managed policy document, so the repair belongs to whoever administers the machine. That person can make the named document a parseable JSON object, or delete it, whether it is a file, a profile, or a registry value. A `managed-settings.json` with no content is harmless to launch because it counts as `{}`. These steps resolve the `Managed settings document could not be parsed` error.